**I only need to tweak one tool's description partway through a conversation, same name. Surely a plain `tool_addition` handles that on Claude Fable 5.2?**

Only under the `inline-tools-2026-09-15` beta. Preserved thinking on the Claude API ties `thinking` blocks to the tools that came before them, so rebuilding a same-name tool's description or schema breaks the match. With that beta, a `tool_addition` carries the new definition, which makes the change append-only.

Without the beta you have two options. Keep the first-sent bytes for the life of the conversation and accept that the definition is stale, or offer the changed text under a new tool name.